`tfcompat`, the breaking-change tool in Anthropic's anthropics/terraform-provider-anthropic repository, compares two builds of the provider without using the network. It achieves this in its host step: each of the two providers, the one from the old checkout and the one from the new checkout, runs behind a relay. The relay answers `ConfigureProvider` itself, so nothing reaches the network.